**Blanks in place of invented authorities**

Inventing a citation in a demand letter is treated as malpractice exposure, so a missing authority is left blank. A draft can therefore come back with `[CITE:___]` placeholders still unfilled. When the user has supplied authorities in the demand intake, those go into the draft, and otherwise the gaps are kept. This is the rule of `/demand-draft`, a skill in the litigation-legal plugin of Anthropic's claude-for-legal repository, which counts citation research among the tasks it does not perform.